`--workdir`, `--max-idle` and `--log-format` are flags of `ant beta:worker poll`, the `ant` CLI worker that executes tool calls for self-hosted Claude Managed Agents. The first names the directory that tools operate in and are sandboxed to, and it defaults to `.` when left out. The default of `--max-idle` is `60s`. This command therefore uses both defaults:

```sh
ant beta:worker poll --environment-id env_...
```

Details on `--max-idle` and `--log-format` appear in `ant beta:worker poll --help`.